Compaction and the prune both left Anthropic's 20-issue triage job on Claude Sonnet 5 essentially unchanged in the August 19, 2026 runs, which had prompt caching and input trimming on. Compaction was set to trigger at 50,000 input tokens. It ran a single time, close to the end of each run, and lowered cost by 7%, below the 10% that the comparison requires to register a change. The prune acts on search results longer than 2,000 characters, and since none were that long, it rewrote nothing.